Turning a set of interview transcripts, survey results or usability test notes into themes, insights and prioritized recommendations is a job that Claude can take on through a single slash command. Pasting transcripts is the route for anyone without integrations, while connecting user feedback tools allows raw data to be pulled in. The Design plugin, published in Anthropic's `knowledge-work-plugins` GitHub repository, offers this workflow as:

```
/research-synthesis
```